A finance lead's company customised its Oracle NetSuite account years ago, and she doubts that any generic tool will understand how its records look.

When a plant names a supported connector in Step 1, the Claude for Manufacturing `onboarding` skill tells Claude to test it and report what it actually returns for that account, without assuming the standard schema. For the ERP, the orders-and-invoicing system, Claude checks the record types that the plugin uses and asks the scope, revision, cost-field and work-order questions in `reference/erp-scope.md`.

If the connector turns out not to be live, Claude quotes its row in the setup-steps table of `known-systems.md` word for word. That table is the only place where the steps are written, and Claude never improvises one, such as "sign in and authorise."